**Q: My notes for Claude Desktop on 3P list `coworkEgressAllowedHosts` and `coworkVmDiskSizeGB`. Those are still the current key names, right?**

Your notes are out of date: those were the names before version 19.28495.0 of Claude Desktop on 3P (third-party). The key that was `coworkEgressAllowedHosts` is now `allowedEgressHosts`, shown in the app as "Allowed egress hosts". The key that was `coworkVmDiskSizeGB` is now `workspaceVmDiskSizeGB`, shown as "Workspace VM disk size".

Both are managed-configuration keys in the Capabilities category, and both also work with the Admin Console. Not every key with that prefix has a former name listed; `coworkTabEnabled` ("Allow tasks"), for instance, is a current key name.